**The stop procedure for a running agent**

The stop procedure for a Claude Managed Agents (beta) agent has six steps:

1. Send the `user.interrupt` event by itself.
2. For a scheduled agent, pause the deployment, or archive it to end the schedule permanently.
3. Rotate any key that might be exposed, at the service that issued it.
4. If workflow runs are open, send a `user.message` asking the agent to stop them.
5. Wait for the session to go `idle`.
6. Archive the session to keep its history, and delete it when the history is no longer needed.